# How to Prepare Breakout Rooms Safely with the Zoom Web SDK

Breakout rooms let a Zoom host split meeting participants into smaller groups. The Zoom plugin for Claude, a partner-built plugin in the anthropics/knowledge-work-plugins repository, includes a breakout-rooms reference in its meeting-sdk skill. That reference names three best practices for Web SDK code: check support before creating rooms, check a user's status before assigning them, and handle errors according to the method that failed. The steps below cover the two checks and one condition that applies while rooms are running.

**Step 1: Confirm that breakout rooms are supported.** Call `getBreakoutRoomOptions` and continue only when `isSupportBreakoutRoom` is true.

```javascript
ZoomMtg.BreakoutRoom.getBreakoutRoomOptions({
  success: (response) => {
    if (response.result.isSupportBreakoutRoom) {
      // Proceed to create rooms
    }
  }
});
```

**Step 2: Look up each user before assigning them.** Pass the user's ID to `getUserStatus` and read `attendeeStatus` from `response.result`. The value 3 stands for IN_BO, which means the person is already inside a breakout room. Such a user should be moved instead of assigned.

```javascript
// Check before assigning
ZoomMtg.BreakoutRoom.getUserStatus({
  userId: userId,
  success: (response) => {
    const { attendeeStatus } = response.result;
    if (attendeeStatus === 3) {  // IN_BO
      // User already in a room - move instead of assign
    }
  }
});
```

**Step 3: Leave someone in the main session.** The main session is the original meeting that participants leave when they enter breakout rooms. The plugin's reference warns that if no participant remains there while breakout rooms are running, the main session may close after a timeout. When planning assignments, keep at least one participant back. Either the host or a bot can fill that role.